**Value formats by deployment in Claude Desktop on 3P**

Claude Desktop on third-party (3P) expects values in a form that depends on where they are set:

- macOS profile or Windows registry: strings. A native boolean or integer is also read.
- Linux file or bootstrap response (the configuration a bootstrap server returns): JSON.
- Enterprise Admin Console: fields on the console's pages, an imported file, or JSON in an Admin API request.

The first two rows belong to configuration on the device. For example, an integer written as a string in a macOS profile is `"3600"`.